How much error handling does a museum-shop gift advisor still need once it adopts the helper class in its SDK? Its developer would like to delete all of it.

The SDK thread helper manages message threads, the Claude API beta (header `message-threads-2026-08-12`) that holds a conversation on the server. When a continue request gets the 404 code `thread_not_found`, the helper sends one create request with the full conversation on its own and strips the `cache_control` breakpoints of earlier turns from it.

Two gaps remain. The automatic replay can include a response that stopped with `schema_enforcement_failed`, possible on models later than Claude 5.5, which a replay should leave out. If the helper's params end with that `assistant` message, remove it from `messages` before creating the new thread. The helper also never retries a continue request after a dropped stream.